# What an MCP Bundle is

Claude Desktop can load an MCP (Model Context Protocol) server that lives on the user's own computer, and the MCP Bundle is the package format for delivering one. An MCP Bundle, abbreviated MCPB, is a zip archive with the file extension `.mcpb`. Inside it are a local MCP server and a `manifest.json` file. Claude Desktop installs the archive as a desktop extension in a single click, much as a web browser installs a browser extension.

After installation, the server runs on the user's machine and communicates over stdio transport, meaning standard input and output. Because of where it runs, it can reach local files, tools installed on that computer, and systems behind the user's firewall, and none of this requires cloud infrastructure.

Three further properties describe the format. An MCPB carries all of its dependencies inside the archive. It works offline. It does not require OAuth.

The alternative is the remote connector, and the two differ in location and transport. An MCPB runs on the user's machine via stdio, with access to local and internal resources. A remote connector runs on the developer's servers via HTTPS, and it is accessed through Anthropic's infrastructure.

Organizations tend to build MCPBs for three purposes. The first is a secure proxy to internal MCP servers. The second is access to internal documentation. The third is connecting development tools while preserving the organization's security architecture.